Choosing a database on AWS means deciding among several kinds of engine, and the chosen one then has to be operated. Relational, key-value, document, wide-column, graph, time-series, and in-memory engines are all within the range of one plugin's database skills in the Claude plugin marketplace. That plugin is AWS Core, whose broader purpose is building, deploying, and operating AWS applications.